**Who actually built the first version of Pendo's Novus? I assumed a big engineering team.**

It was much smaller than that. According to Zain Lakhani, Pendo's Chief AI Officer, Novus started as just two people building together: Lakhani himself and Pendo's CEO. Novus is Pendo's product that detects and fixes usability issues in customer applications. In Anthropic's customer Q&A with Pendo, Lakhani said, "Just the two of us were able to ship production software with the Agent SDK." So the starting team for Novus was one AI executive and one chief executive, and by Lakhani's account what the pair shipped with the Agent SDK was production software.